**What a shortened MCP pagination request leaves out**

A brief pagination example for Model Context Protocol (MCP) version 2026-07-28 may show nothing in `params` except a cursor:

```json
{"jsonrpc": "2.0", "id": "124", "method": "resources/list", "params": {"cursor": "eyJwYWdlIjogM30="}}
```

Copying that as is would skip metadata whose required fields MUST accompany each request, paginated or not. The omitted entries are named `io.modelcontextprotocol/protocolVersion`, `io.modelcontextprotocol/clientInfo` and `io.modelcontextprotocol/clientCapabilities`, and together they are known as the `_meta` request metadata.